**New to Claude Platform: is a "Skill" some kind of fine-tuned model?**

*A colleague mentioned Agent Skills and I pictured a specially trained Claude.*

A Skill is a folder, not a model. An Agent Skill bundles instructions, scripts, and resources in an organized way, and that bundle extends what Claude can do. You still choose a regular supported model for the request and attach the Skill to it.

Through the Claude API there are two places to get Skills. Anthropic pre-builds and maintains some, such as `pptx` and `xlsx`. You can also create custom Skills and upload them yourself. Either kind is named in the `container` parameter of a Messages API request and runs in the code execution environment, so the request needs the code execution tool.